**Trimming continue requests too far**

Code that builds follow-up turns for a Claude API message thread (beta) leaves out `system` and `tools`, since the thread keeps them from the create request. Stripping `fallbacks` the same way is a mistake. If the thread was created with that server-side fallback parameter, a continue request without it is rejected. The reverse also fails: a thread started without `fallbacks` refuses a continue request that introduces it. Both cases come back as a 400 error whose code is `thread_fingerprint_mismatch`.